Getting tool inputs to stream under the Python tool runner

Some tool inputs are large, such as the text of a file that Claude is writing. To have such an input stream while it is being generated, a developer using the beta tool runner in the Claude API's Python SDK (`client.beta.messages.tool_runner(...)` with `stream=True`) turns on eager input streaming where the tool is declared. The setting belongs to the decorator on the tool function and is written `@beta_tool(eager_input_streaming=True)`.

```python
@beta_tool(eager_input_streaming=True)
def save_story(path: str, contents: str):
    """Save a story to the given path"""
    ...
```